"Claude can write that itself, so why maintain it?" asks the lead of a bike-share operations team. The proposal is to delete a tested program that totals trips per station and replace it with a paragraph describing the calculation.

Keeping the program is the better choice. An Agent Skill on Claude Platform, a `SKILL.md` instruction file with supporting files, can bundle pre-made utility scripts, and they are worthwhile even when Claude could write the code. They offer four advantages:

- They are more reliable than generated code.
- They save tokens, because the code doesn't need to be in context.
- They save time, because no code generation is required.
- They ensure consistency across uses.

For the bike-share team, that means bundling the trip-totalling script in the Skill and having the instructions tell Claude to run it, so each report uses the same calculation.